# Handover notes: what a new owner of an EFS S3 bucket needs in order to repair access

When responsibility for a customer-owned Amazon S3 bucket under Enterprise Frontier Safeguards (EFS, beta) passes to someone else, the setup materials should pass with it. Anthropic reaches the bucket through IAM roles. If something removes that access, the roles have to return exactly as they were, and the method depends on how they were first created.

**Built with Terraform.** Hand over the folder that the setup was applied from, plus the region and values used. The repair is to rerun the apply command printed in the header of the bucket's Terraform file, from that same folder, with the same region and values. A new owner who lacks the folder should contact the Anthropic account team at once.

**Built with your own tooling.** Hand over the file from the **Connect storage** dialog and the role names. The repair is to create the roles again under identical names, using the trust policies and permissions in that file. Without the file, the next step is to contact the account team.

**Built with CloudFormation.** Hand over a warning. If Anthropic's access is lost, the stack must not be deleted or updated, and no second stack may be created for the bucket. The owner contacts the Anthropic account team at once instead.

**Roles with fixed names.** Some setups have roles with fixed names, such as `anthropic-efs-ingest`. Note in the handover which file was deployed, because it is the reference for a repair. Such a setup is restored in its existing form by the matching method above and is never moved to a different setup file.